**The vendor says they're fixing the issuer mismatch on their MCP server, but I need to connect from Claude Code today. Any workaround?**

Yes, with a cost. Start Claude Code with `MCP_SDK_GENERATION=v1` and sign in to the server again. This turns off the issuer check, the step of an MCP OAuth sign-in where Claude Code compares the redirect's `iss` parameter with the issuer in the server's metadata.

The effect isn't limited to the broken server. You give up a protection against authorization server mix-up attacks for every server, and token requests can travel over plain HTTP. Use it only to connect while the repair is pending, and prefer the server-side fix, where the authorization server returns the issuer it advertises.